**Q: Suppose the Tasks and Events Working Group agrees on an MCP spec change. Is it done at that point, or does someone else sign off?**

Agreement inside the group is only the first step. In the Model Context Protocol (MCP) Tasks and Events Working Group (WG), an additive spec change needs WG consensus followed by Core Maintainer approval. A breaking or fundamental spec change needs WG consensus, then Core Maintainer approval plus wider review. Two related decisions have their own rules. Expanding the group's scope requires Core Maintainer approval, so the WG cannot widen its own remit. Approval of new WG Members is handled by WG Member sponsors.